Aisha, a machine learning engineer, ran her AWS refresh command, finished the browser sign-in and watched it succeed. She retries in Claude Code and gets `AWS credentials expired or invalid` again. Running the login a third time seems pointless, and she wants to know whether the identity itself works.

When this Claude Code error repeats after a successful refresh command, the next step is to confirm that the identity is valid outside Claude Code:

```bash
aws sts get-caller-identity
```

She runs it in the same shell and with the same profile, so the check covers the identity in question. The error comes from a 401 returned by Claude Platform on AWS or the Mantle endpoint, meaning the AWS session token expired or was rejected. If her message's hint says credentials are managed by this environment, this check doesn't apply, and she retries or contacts her administrator.